**What goes inside the string the server hands back**

While debugging her MCP (Model Context Protocol) client, Aiko notices that a server's reply holds a long string that looks like base64. She considers decoding it to show the user a progress message.

That string is `requestState`, an optional field of `InputRequiredResult` in the Multi Round-Trip Requests pattern of the MCP 2026-07-28 specification. An `InputRequiredResult` tells the client that more input is needed before the request can finish. The `requestState` value is opaque and meaningful only to the server. Server authors may encode it in any format, such as base64-encoded JSON, an encrypted JWT or serialized binary.

Aiko's plan is not allowed: clients MUST NOT inspect, parse, modify or make any assumptions about the contents. A value that happens to decode cleanly is no exception. Her client keeps the string untouched and echoes the exact value when it retries the original request.